Users of a video-subtitling service upload a long file and only afterward learn that their company's payment link to the service has ended. The developer wants the product to find out earlier.

Because Anthropic doesn't tell you when a customer unlinks, an app using Linked billing (Claude Platform OAuth, beta) decides when to look. There are three moments to choose from:

* **On a refusal:** find why the request was refused, then check whether the customer is still linked.
* **Before billing:** check when the customer starts something in your product that bills them.
* **On a schedule:** check every customer, keeping your view of who is linked current.

A check at the start of the job suits the subtitling service. The trade-off is volume: more frequent checks reveal an unlink sooner and cost more requests.